A client service associate logged a reminder to retitle a rental property against a family's shared record, not under either spouse's name. Months later he wonders whether a lookup of the husband and the wife would ever turn it up.

A lookup of the individuals alone would miss it without any warning, which is why the estate-and-tax-brief skill in Anthropic's Claude for Financial Advisors plugin tells Claude to query the CRM at both grains. Claude reads the household record's own notes, tasks and events, and also each person contact's. In Wealthbox, one of the CRMs the skill supports, a household is itself a contact with its own id, and the same list calls run against it. According to the skill, estate items are routinely linked to the household record rather than to either spouse.